The **Testing** status matters in a special way for organizations that Anthropic has limited to billing customers. For such an organization, a link between a Linked billing app (Claude Platform OAuth, beta) and the organization that owns the app works only in **Testing**, the status of an unpublished app. Once you publish, requests billed through that link get `linked_billing_required`.